**We want to stage our web tool blocklist in config today and launch web access next month. Safe on self-hosted Claude Managed Agents?**

Only if you also write `web_tools.enabled: false` explicitly. That setting (`CMA_WEB_TOOLS__ENABLED`) decides whether agents can use the `web_search` and `web_fetch` tools. Its default is `false`, but the default flips to `true` as soon as you set another `web_tools` setting, such as `web_tools.blocked_domains`, `web_tools.allowed_domains`, or `web_tools.max_content_tokens`.

Adding the blocklist by itself would therefore turn the web tools on at the next server restart. Keep the explicit `false` beside it, and change it to `true` on launch day.